**Giving a review agent a CI status tool from a file**

A code-review agent on the Claude API may need to look up CI results by pull request number. Describe that capability as a tool with `"type": "custom"` in its own JSON file, then list `./tools/*.json` under `tools` in `agents/reviewer.md`. When `ant apply` (`ant` CLI 1.30.0 or later) runs, it places the definition in the agent's tool list. The file, saved as `agents/tools/get_ci_status.json`, reads:

```json
{"type": "custom", "name": "get_ci_status", "description": "Get the CI status of a pull request", "input_schema": {"type": "object", "properties": {"pull_request": {"type": "integer", "description": "Pull request number"}}, "required": ["pull_request"]}}
```